**Q: What do I switch on so members can make their own skills and pass them around? Claude Enterprise, HIPAA configuration applied.**

The switches are all in the "Policy" tab of **Organization settings > Plugins & skills**, and an Owner has to turn them on:

- Creating skills in Claude and Cowork needs both **Skills** and **User-created skills**.
- Sharing a skill with one member or the whole organization needs skill sharing.
- Sharing a skill with a group needs **Share with groups**.

The HIPAA configuration brings Claude Code and Cowork sessions on a member's own computer (local mode) under your Business Associate Agreement (BAA), but the BAA covers none of these skill features, so protected health information must be kept out of them. Record a skill in Cowork, where Claude watches the screen, is not available under the configuration.